**Q: I typed a lot of my own code into the Notebook in Claude Science app chats. I figured that moves to Claude with the chat, right?**

It doesn't. Code you typed in a chat's **Notebook** in the standalone Claude Science app, along with what it printed, stays behind. The one exception is code that's part of the record of how a saved file was made.

If you can still get into the app, save a copy yourself: open the chat's menu, pick **View notebook**, then select **.ipynb**. The download is a zip file, and the notebooks inside it contain no plots. This works one chat at a time, so repeat it for every chat you care about.